**Zoom plugin recommendations for maximum browser compatibility**

The browser-support reference in the Zoom plugin for Claude (`partner-built/zoom-plugin` in `anthropics/knowledge-work-plugins`) makes four recommendations for maximum compatibility with the Zoom Meeting SDK for Web:

1. Use Chrome or Edge on desktop.
2. Enable SharedArrayBuffer headers for HD features.
3. Test on iOS Safari for mobile users.
4. Provide fallback messaging for unsupported features.

SharedArrayBuffer is a browser capability that some SDK features require, and the headers to enable for it are COOP/COEP.